`ToolError` is the exception that a tool raises in the Anthropic Python SDK to report an error back to the model. It is imported from `anthropic.lib.tools`, while the `@beta_tool` decorator, which turns a Python function into a tool, is imported from `anthropic`:

```py
from anthropic import beta_tool
from anthropic.lib.tools import ToolError
```

The exception takes either a string message or a list of content blocks. From a browser or computer toolset, only its text blocks are sent. The SDK treats a `ToolError` as an intentional error response and does not log it.